How much code runs before each boundary is answered twice, as an absolute line count and as a share of core LoC, with a record of what "core" included. If configuration decides whether the boundary exists, the default and the boundary-maximizing configuration both get figures. Alongside these appear the number of entry points, item counts by boundary and intent class, state-ordering findings grouped by shape, and unintended-early and boundary-bookkeeping findings grouped by boundary, with unproven items kept in their own list. These figures make up the early reachability audit's report in the Claude Security plugin's attack-surface-analysis skill.